To show display names for the options of a single-choice field in an MCP (Model Context Protocol) `elicitation/create` form, a server should use `TitledSingleSelectEnumSchema`. The legacy approach puts the values in a required `enum` array on a `type: "string"` property and the labels in an optional `enumNames` array, with optional `title`, `description` and `default`. JSON Schema 2020-12 does not treat `enumNames` as standard. The 2026-07-28 MCP specification names this legacy interface `LegacyTitledEnumSchema` and states that a future version will remove it.